**Detecting a `tool_use` content block after the C# v13 upgrade**

Code that looked for a tool-use block with `block.Type.GetString() == "tool_use"` was written for v12 of the Anthropic C# SDK, where a union's `Type` was a `JsonElement`. Version 13 gives each union an enum with a member for every variant and exposes `Type` as `ApiEnum<string, T>`, on `RawMessageStreamEvent.Type` as well as `ContentBlock.Type`. For a type string that the installed version has no member for, call `block.Type.Raw()`. The content-block enum is `ContentBlockType`:

```csharp
if (block.Type.Value() == ContentBlockType.ToolUse) { }
```